"Why does one of these end in `-v1` and the other not?" asks a new hire reviewing a pull request for a fitness-coaching app on Amazon Bedrock. The change adds Claude Sonnet 4.6 beside Claude Opus 4.6, and she suspects a typo.

Both lines are right:

```text
anthropic.claude-opus-4-6-v1
anthropic.claude-sonnet-4-6
```

Claude Opus 4.6 is the final model whose Amazon Bedrock ID carries the `-v1` suffix. Anthropic stopped adding it beginning with Claude Sonnet 4.6. The two models share a version number, which makes the mismatch look accidental, yet tidying them to match would produce a name that differs from the real ID.

When the app later adopts Claude Opus 4.7 or Claude Opus 4.8, those Bedrock IDs go without the suffix as well: `anthropic.claude-opus-4-7` and `anthropic.claude-opus-4-8`.